# Review Guide: Checking a Flutter Zoom Video SDK App's Event Handling

A reviewer can assess a Flutter app on the Zoom Video SDK against the "Event Handling Pattern" example in the video-sdk skill of the partner-built Zoom plugin, part of the anthropics/knowledge-work-plugins GitHub repository. Five questions cover much of that example's advice.

**Where do events go?** The example advises binding the SDK event listener early and sending events through one reducer or state manager, the single component that turns events into app state. A listener bound late, or events split among several state holders, departs from it.

**Which events are handled?** Look for the typical events the plugin says to prioritize: session join/leave, user join/leave/video/audio status, share status, error and subscribe-fail events, and chat/command channel events. An app that handles only joins and leaves is missing several groups, including the failure events.

**What drives media status on screen?** UI state should be updated from `onUserVideoStatusChanged` and `onUserAudioStatusChanged`. If the interface changes only on the assumption that an action worked, it relies on optimistic-only state, which the plugin says to avoid.

**How many routines refresh the participant list?** The plugin recommends one code path, so that state drift is avoided. Two separate refresh routines are a reason to ask for consolidation.

**Can the app be validated on two devices?** The plugin's minimum realtime media UX checklist for practical two-device validation asks for joining and leaving a session, muting and unmuting the local mic, turning local video on and off, switching cameras, toggling the speaker, remote participant video tiles, and a timestamped event log panel.